Two tickets land on the same day for a veterinary clinic's front-desk assistant on Claude Opus 5.6. The first says the large tool library crowds the context. The second says the booking tool should vanish on holidays. Long chats depend on the prompt cache, and editing `tools` would invalidate all of it.

The Claude API has two features that change which tools Claude sees while preserving the cache. The tool search tool answers the first ticket: Claude discovers tools from the library, and the discovered schemas are appended to the request, not swapped in. Mid-conversation tool changes answer the second: the application adds or removes tools between turns, and the cached prefix survives. That feature is in beta, needs the header `inline-tools-2026-09-15` or `mid-conversation-tool-changes-2026-07-01`, and is not available on Claude Sonnet 5.

Tool search is for discovery by Claude, while mid-conversation tool changes are for control by the application.